Claude for Manufacturing's `approval-gates.md` gives its skills a fixed sequence for a draft that is being shown for the first time. The skill shows the full draft and then stops. It writes or publishes only after an explicit yes, and that yes has to be given after the draft was on the screen. In the file's words, "The turn that first shows a draft never also writes it."